**Decision guide: planning a Zoom RTMS build with the Zoom plugin**

The Zoom plugin for Claude (`partner-built/zoom-plugin` in Anthropic's `knowledge-work-plugins` repository on GitHub) has a "Real-Time Media Streams" use case. The four questions below follow its guidance.

**1. Does RTMS match the job?** Zoom RTMS (Realtime Media Streams) fits when an app needs live meeting audio, video, transcripts, chat or screen share for real-time AI processing, transcription, analysis or recording. The media is reached through WebSocket connections, and no meeting bot is involved.

**2. Are the prerequisites in place?** The plugin lists three:
- The RTMS feature must be enabled on the app.
- The app needs a webhook endpoint.
- The app needs a WebSocket client.

**3. SDK or manual WebSocket?** Two approaches are offered for consuming the streams.

| Approach | Best for |
|---|---|
| SDK (`@zoom/rtms`) | Most use cases |
| Manual WebSocket | Full protocol control |

A team with an ordinary transcription or recording project would start from the `@zoom/rtms` SDK. A team that wants full control of the protocol would write the WebSocket handling itself. The plugin points to a separate document for each path, an SDK Quickstart and a Manual WebSocket guide.

**4. Which plugin skills apply?** Two are marked as needed. The primary skill is zoom-rtms, where the comprehensive documentation lives. The second is webhooks, which deals with receiving the events sent when RTMS starts and stops.